**Does a working certificate job break now that its endpoint is deprecated?**

Meilin maintains a scheduled job at a university library that uploads a CA certificate for the library's MCP tunnel. A colleague told her the call it makes has been deprecated, and she wonders whether she must rewrite it tonight.

She does not have to. Existing integrations that call the Claude Admin API endpoint `POST /v1/organizations/tunnels/{tunnel_id}/certificates` continue to work during the migration window. Her job keeps sending the beta header and using the scope it already has:

- header: `anthropic-beta: mcp-tunnels-2026-05-19`
- scope: `org:manage_tunnels`

The reprieve is temporary, because the endpoint will be removed after the migration window. Meilin schedules a move to its replacement, `/v1/tunnels` on the Claude API, which uses the `mcp-tunnels-2026-06-22` beta header and a WIF token with the `workspace:manage_tunnels` scope.